BT.601 is the conversion that the Zoom plugin's UI Integration Guide for Zoom Video SDK Windows applies to turn YUV values into RGB, using integer arithmetic only. It first offsets the inputs: C is Y minus 16, D is U minus 128 and E is V minus 128. Each color channel is then a weighted sum plus 128, shifted right by 8 bits.

```cpp
int C = Y - 16, D = U - 128, E = V - 128;
int R = (298*C + 409*E + 128) >> 8;
int G = (298*C - 100*D - 208*E + 128) >> 8;
int B = (298*C + 516*D + 128) >> 8;
```